# Meeting Error Codes in the Zoom Meeting SDK for Windows

The Zoom plugin, a partner-built Claude plugin in the anthropics/knowledge-work-plugins repository, includes a troubleshooting guide for the Zoom Meeting SDK on Windows, written for SDK v6.7.2.26830. The guide recognizes a failed meeting join in two ways: the callback `onMeetingStatusChanged()` fires with `MEETING_STATUS_FAILED`, or the program shows "Join meeting failed: [error code]". The code number then points to a cause and a remedy.

| Code | Enum value | Meaning | Remedy |
|---|---|---|---|
| 0 | `MEETING_SUCCESS` | Success | None needed |
| 1 | `MEETING_FAIL_NETWORK_ERR` | Network error | Check the internet connection |
| 2 | `MEETING_FAIL_RECONNECT_ERR` | Reconnection failed | Retry joining |
| 3 | `MEETING_FAIL_MMR_ERR` | Multi-media router error | Contact Zoom support |
| 4 | `MEETING_FAIL_PASSWORD_ERR` | Wrong meeting password | Verify the password |
| 5 | `MEETING_FAIL_SESSION_ERR` | Invalid meeting session | Verify the meeting number |
| 6 | `MEETING_FAIL_MEETING_OVER` | Meeting has ended | Join a different meeting |
| 7 | `MEETING_FAIL_MEETING_NOT_START` | Meeting hasn't started | Wait for the host to start it |
| 8 | `MEETING_FAIL_MEETING_NOT_EXIST` | Invalid meeting number | Verify the meeting number |
| 9 | `MEETING_FAIL_MEETING_USER_FULL` | Meeting at capacity | Wait for a slot or use livestream |
| 10 | `MEETING_FAIL_CLIENT_INCOMPATIBLE` | SDK version incompatible | Update the SDK |

Several patterns help in reading the table. Codes 5 and 8 describe different conditions, an invalid session and an invalid number, yet share one remedy. Codes 6, 7 and 9 concern the state of the meeting itself: finished, not yet begun, or full. Code 3 is the only entry that the guide sends to Zoom support, and code 10 is the only one that calls for a newer SDK. The guide also notes that error codes can differ between SDK versions.